# Policy Review: Comments on a Draft Rule for Using Claude in a Legal Team

Three clauses from a draft internal policy appear below, each compared with Anthropic's stated perspective as of June 2026.

**Clause 1:** "Anthropic guarantees that using Claude is safe for privilege."

*Comment:* Revise this clause. Anthropic thinks lawyers can use Claude for research, drafting, contract review and litigation prep without risking privilege or client confidentiality, but it attaches a condition: the right configuration and the right practices. It also presents this as its own view of its products and the public record, and expressly not as legal advice. Jurisdiction, clients and matters determine the right answer for a practice.

**Clause 2:** "All work done with Claude is protected work product."

*Comment:* This is too broad. The work-product doctrine covers material a lawyer prepares in anticipation of litigation. It is generally tied to litigation, and jurisdictions differ on its scope. For work unrelated to litigation, Anthropic points to two other supports. The first is attorney-client privilege, where it applies. The second is Anthropic's contractual no-training and confidentiality commitments. Neither requires litigation to exist.

**Clause 3:** "Staff may send Claude's answers to legal questions onward as advice, with no lawyer involved."

*Comment:* Reverse this clause. Protection is stronger when a lawyer visibly directs the work and the AI output serves as the attorney's draft, never as a replacement for advice. Using AI in place of a lawyer, instead of under one, is also where unauthorized-practice concerns are now arising.

**Suggested replacement for clause 3:** "A lawyer directs each use of Claude, treats the output as a draft, verifies it against primary sources and documents the AI use."

The revised policy should go to the team's own counsel, who can decide whether it meets the team's obligations.